**Q: With `check_jti` at its default on my Anthropic federation issuer, every token is single-use, correct?**

Not every token. In the Anthropic Terraform provider, the optional boolean `check_jti` on `anthropic_federation_issuer` controls whether the jwt-bearer exchange enforces JTI single-use, which is replay protection, for tokens from that external identity provider. It does default to true.

The limit is that the check applies only to assertions that carry a `jti` claim, the token's identifier. A token without `jti` is still accepted, and no single-use enforcement is applied to it. With the default setting, then, replay protection covers the issuer's tokens that include `jti` and does not cover those that leave it out.